When a user asks an AI agent to convert image formats, including camera RAW, HEIC, AVIF, JPEG XL, PSD or PDF, the Contenta Converter plugin has a component intended for that request. The plugin's listing in the Claude marketplace names such format conversion as a situation in which to use contenta-image-processing, which is included with the plugin.